**Q: I called `converse_stream` on Amazon Bedrock, it returned right away, and I expected Claude's finished text in the response. Where is it?**

The finished text isn't there, because `converse_stream` returns before generation is complete. What you get back immediately is an initial response containing a `stream` object, which you reach in Python as `response["stream"]`. That object is a generator: it yields events one at a time as Claude generates text, and each event carries a small chunk of the overall response. Iterate over it to receive the output:

```python
response = client.converse_stream(messages=messages, modelId=model_id)

for event in response["stream"]:
    print(event)
```

Here `client` is your Bedrock client, `messages` is the conversation, and `model_id` identifies the model. If you want the complete message, collect the text chunks as they arrive.